**Getting a Claude project to a few people, many people or everyone**

On Claude's Team and Enterprise plans, a project can reach one colleague entered by name or email, a whole batch through a pasted list of email addresses, or the full organization. People added directly are notified by email, and the project shows up under "Shared with you." Choosing "Everyone at [your organization]" instead lets coworkers discover it in the "Organization" tab. All of these routes begin by opening the project and clicking the "Share" button to the right of its name.